Either the old text stays in an instruction position or the earlier reasoning goes: that is the choice for an editable file sitting in the opening message or `system` of a Claude conversation in progress. Relocating it requires a recorded strip, a single deletion of every prior `thinking` and `redacted_thinking` block, done between tool rounds. Leaving both fields as last sent preserves the thinking produced since they last changed, with updates appended as `tool_use` / `tool_result` pairs. Leaving it is not available for a secret, injected text or personal data that has to be deleted.